The 2026 State of AI Agents Report predicts that, as organizations mature their agent deployments, the resulting gains will unlock categories of work that weren't economically viable before. Its examples are comprehensive competitive analysis, continuous documentation and proactive customer outreach. The report also forecasts that the organizations capturing the most value in 2026 will be pursuing opportunities that exist only because of compounding efficiency gains.